A logistics team has a route-planning agent on Claude Managed Agents. Their homemade rule for knowing that the job has finished is to wait for a few quiet seconds, and they want something dependable.

The session's event stream carries the needed signal. A client should leave its loop in two cases: a `session.status_terminated` event, or a `session.status_idle` event whose `stop_reason.type` is anything other than `requires_action`. That one value is excluded because it means that the agent is waiting on the client. In the TypeScript SDK (beta namespace), with `handle` as the team's own event handler:

```ts
const stream = await client.beta.sessions.events.stream(session.id)

for await (const event of stream) {
  handle(event)
  if (event.type === 'session.status_terminated') break
  if (event.type === 'session.status_idle') {
    if (event.stop_reason.type === 'requires_action') continue
    break
  }
}
```

The final `break` covers `end_turn`, `retries_exhausted` and `budget_reached`.